A startup founder adds up the token figures that come back after each delegated code review, hoping to see how much work each review took. One review made dozens of tool calls, yet its number looks surprisingly small.

The figure measures something narrower than she assumed. In the Claude Agent SDK for Python, the built-in `Agent` tool returns `usage` and `totalTokens` in its `"completed"` output. Claude Code fills both from the subagent's final API request, not from the whole run. Summing them across tasks therefore leaves out every earlier request that a subagent made. She should label the values as final-request counts when she reads them from `UserMessage.tool_use_result`.

```python
def report(result: dict) -> None:
    if result["status"] == "completed":
        print("Final request tokens:", result["totalTokens"])
        print("Final request output:", result["usage"]["output_tokens"])
```